**Getting a standup update written from recent work**

An engineer who needs a status update for the team's standup can have Claude Cowork produce it based on recent activity instead of writing it from scratch. This ability comes from the Engineering plugin, the Cowork plugin for engineering workflows that works with existing tools or standalone. The skill that generates the update is `/standup`.